**My Claude Code cloud scheduled task gets `ENOTFOUND` for one host and a 403 for another. How do I tell whether they're being blocked?**

Either symptom can mean a block. In a Claude Code cloud session or cloud scheduled task, a `403` or a DNS error such as `ENOTFOUND` may indicate that the host is missing from the cloud environment's allowlist, the list of domains its sessions may reach. Compare the host against that list to confirm.

For the 403, inspect the response headers. This combination confirms the block:

```text
HTTP 403
x-deny-reason: host_not_allowed
```

The absence of that header proves nothing, though. Some blocked requests return a `403` without it, so checking the allowlist is still the step to take.